**Unbuffered, unchecked tool input from Claude**

To watch a long tool argument appear as Claude composes it, a Messages API client needs the server to pass the input along with no prior buffering or JSON check. That behavior, a form of message streaming, is called fine-grained tool streaming. Small increments are not guaranteed everywhere: with models later than Claude 5.5, a tool under strict tool use (inputs held to its JSON Schema) may have its input delivered in bigger pieces or in a single piece.